**Worked example: one request, several reviewers**

A developer has the PR Review Toolkit plugin from Anthropic's claude-plugins-official repository installed. Her branch introduces a `UserAccount` type, wraps some calls in try/catch blocks and adds documentation comments. She wants all of it examined before the pull request (PR) goes up, so she lists several aspects in one message:

```
"I'm ready to create this PR. Please:
1. Review test coverage
2. Check for silent failures
3. Verify code comments are accurate
4. Review any new types
5. General code review"
```

Asking for multiple aspects this way triggers all the relevant agents. Items 2, 3 and 4 line up with her three changes.

Item 2 matches silent-failure-hunter, the error handling agent, which is meant for reviewing try/catch blocks, for newly implemented error handling, and for PRs with error handling before they are finalized. It checks her catch blocks for silent failures and looks for inadequate handling, inappropriate fallback behavior and missing error logging, flagging the severity of what it finds.

Item 3 matches comment-analyzer, intended for use after adding documentation, before finalizing PRs with comment changes, or when reviewing existing comments. It tests her comments against the actual code and considers documentation completeness, comment rot and technical debt, and misleading or outdated comments.

Item 4 matches type-design-analyzer, suited to new types, PRs with data models and type refactoring. It reviews design quality and invariants, giving `UserAccount` a 1-10 rating for each of type encapsulation, invariant expression, type usefulness and invariant enforcement.